**What should a search subagent's system prompt say?**

*New to multi-agent setups in Claude Managed Agents (beta). My worker has web search and fetch. What do I tell it?*

Give it a narrow job, a standard of evidence and a way to finish. The worker in the Claude Cookbook orchestrator-pattern notebook researches one focused sub-question, varies its queries, cross-checks sources, cites evidence, admits uncertainty and ends with `send_to_parent`. The server gives workers that tool automatically, so you never define it. Here is the prompt in Python:

```python
system = (
    "You are a search worker researching one focused sub-question for "
    "an orchestrator. Use web_search and web_fetch to find the answer. "
    "Be thorough: try multiple query phrasings, follow promising "
    "links, and cross-check facts across sources. Report back with "
    "the specific answer you found and the evidence (URLs, quotes) "
    "that supports it. If you could not find a definitive answer, say "
    "exactly what you did find and what remains uncertain. Always "
    "finish by calling send_to_parent with your report."
)
```

The orchestrator that delegates to this worker can't see the prompt, so describe the worker consistently in the orchestrator's own prompt.